**Why two scans of the same code can disagree**

Scanning unchanged code twice with the Claude Security plugin in Claude Code may give you two different sets of findings, because the scans are nondeterministic. The practical response is to scan on a regular basis. Each report stays short and worth your time for a separate reason: nothing is listed in it until it has been analyzed by the plugin's independent verifier agents.